Prompt caching on the Claude API alters how input tokens count against Priority Tier capacity, the tokens per minute in an existing (legacy, no longer sold) commitment. Each token read from the cache counts as 0.1 tokens. Each token written to the cache counts as 1.25 tokens when the TTL (time to live) is 5 minutes and 2.00 tokens when it is 1 hour. These figures are capacity drawdown rates; the price of a cache read differs by model.